The header set for raw HTTP (cURL) calls to the Claude API has three standard members and two conditional ones.

| Header | Value | When sent |
| --- | --- | --- |
| `Content-Type` | `application/json` | Standard, required |
| `x-api-key` | the API key | Standard, for authentication |
| `anthropic-version` | `2026-10-21` | Standard, required |
| `anthropic-beta` | beta feature IDs | Required for beta features |
| `anthropic-workspace-id` | `wrkspc_...` | Required for a key scoped to the whole organization |

The last row carries an exception: Admin API requests refuse `anthropic-workspace-id`, so it stays off them whatever the key's scope.